**I set `preferredDisplayMode` to `fullscreen` on my MCP App resource and expected it to take over the whole chat area right away. When does Claude act on it?**

Two parts of that expectation need adjusting. First, the preference doesn't open the view full screen. Despite the value's name, it asks Claude to open the view, a rendered instance of your MCP App's UI, in the side panel next to the conversation. Claude reports `fullscreen` for that place too.

Second, the move isn't immediate. Claude tries once, after the view has started and the tool call has returned without an error. The side panel isn't available in every organization or conversation, and the field is an extension to `_meta.ui` outside the MCP Apps specification.